`BetaLocalFilePolicy` is the `file_policy` that the Anthropic Python SDK ships for its browser toolset (`browser_toolset_20260801`). A file policy is the check that runs on `file_upload` calls before they reach your driver. This one judges paths on the machine that runs the SDK, so mount the upload roots at the same path in the browser's container. A hosted browser cannot mount them; there, refuse path uploads and use `document_ids`, or check paths where the browser runs.

```py
from anthropic.tools.browser import BetaLocalFilePolicy

file_policy = BetaLocalFilePolicy(upload_roots=["/task/uploads"], download_dir="/task/downloads")
```